A project manager at a code-analysis company asks an engineer for the exact day their preview model stops working, so that the move can be scheduled. The service calls `claude-mythos-preview` on the Claude API, and the engineer cannot find a date anywhere.

No date exists yet. Claude Mythos Preview is deprecated, meaning it is retiring soon, but its retirement date is still to be announced. The model has no alias either: `claude-mythos-preview` is its full ID and the only name for it. The status applies to the Claude API, Claude Platform on AWS, Claude Models on Google Cloud (Anthropic managed) and Microsoft Foundry; Amazon Bedrock and Google-managed Google Cloud set their own schedules.

The engineer can begin the move without waiting. The successor is Claude Mythos 5.2 (`claude-mythos-5-2`), which is for verified organizations only; other organizations use Claude Fable 5.2 (`claude-fable-5-2`).